A platform team at a shipping company is designing an internal admin tool for its Claude Enterprise deployment. The lead is drafting a permissions matrix and wants to know exactly which switches exist before assigning any to the tool's modules.

The Compliance API expresses permissions as scopes on a Compliance Access Key, which an owner creates in claude.ai. There are four, and a key carries one or more:

| Scope | Area |
| --- | --- |
| `read:compliance_activities` | Reading the Activity Feed |
| `read:compliance_user_data` | Reading user content such as chats and files, plus organization users and group members |
| `delete:compliance_user_data` | Deleting chats, files, projects and code artifacts |
| `read:compliance_org_data` | Reading organization metadata, effective settings and Security posture |

Three scopes read and one deletes. The lead can give each module a row and mark which of the four it calls for.